Orders for tomorrow's bread are piling up at a wholesale bakery, and the agent that sorts them is paused. The developer on call can't get it going again. On a self-hosted Claude Managed Agents server, an agent that was paused by an administrator or by risk detection, the feature that reviews agent sessions and flags high-risk ones, can be resumed only by an administrator. The developer's move is to ask one.

If the agent's page has no **Resume**, risk detection might be off on the server. Causes to check include `risk_detection.serve` set to `false`, the use of your own authorization service, and a server set up for several tenants. After a resume, the next check can pause the agent again if it still meets the rule for automatic pausing.